Where does a router with six specialist subagents end up once the full migration plan has been applied? For the fictional appliance retailer Tamberwick Home, the answer is a single loop with one skill and eight tools, plus one subagent invoked as a tool and one handoff. The router-and-subagents version is the "before" system kept in `app/`. The finished version sits in `single_loop/`, inside `examples/support-desk` of the anthropics/single-agent-loop-kit repository on GitHub.